A Claude API harness that trims history by discarding its oldest turns breaks preserved thinking, because replayed `thinking` blocks must follow an unchanged conversation. Three routes are open. The work can move to the server, using compaction or context editing. The harness can send only a summary and the new turn, with nothing older, which is called simple compaction. Or it can keep the window and accept losing the retained turns' reasoning, measuring the result. That last route has two forms with the same effect: a deterministic, recorded strip of the thinking, or sending `drop_block`.